`sourcing/<event-id>/<supplier-slug>.bid.txt` is the path under which the supplier-quote-request skill of the Claude for Manufacturing plugin saves each bid ingested at step 11. The file lives on the Open work page, and the Response cell of the tracking table points to it, as in this example:

```
bid 2026-10-22, sourcing/SRC-2026-10-14-PN-4471-B-BO/example-finishing.bid.txt
```

Its content is the record defined in `shared/contracts/supplier-bid.md`. The supplier's PDF or email is not what gets saved, because `source_ref` already points back to the original.